**Decision guide: does the Fysigo plugin for Claude fit?**

The questions below follow what the Fysigo plugin's Claude marketplace listing says about it.

1. **Is the user 18 or older?** If not, the plugin does not apply. The listing restricts Fysigo to users aged 18 and over, and it repeats the "18+ only" marking on the fysigo-mcp component.

2. **Is the goal to run a Fysigo coaching practice from Claude?** That is the plugin's stated purpose. The work goes through the Fysigo MCP connector, Claude's link to Fysigo.

3. **Is the subject one that the plugin covers?** The listed areas are:
   - training programs
   - clients and assignments
   - member-entered peptide and supplement logs and schedules
   - sleep and recovery
   - workout logs
   - recipes and products

4. **Which piece does what?** The plugin includes two components. The Fysigo connector connects to app.fysigo.com. The other component, fysigo-mcp, is for running a Fysigo coaching practice through the Fysigo MCP server.

5. **Does the situation call for fysigo-mcp?** Its description says to use it when the Fysigo tools are connected and a coach or member makes a request such as to build, change, assign, review or log a training program.

As an example, an adult member who has the Fysigo tools connected and asks Claude to log a training program meets the age limit, raises a covered subject, and makes one of the requests named in the fysigo-mcp description.